`last_error` and `last_error_at`, in the read-only `delivery_health.traces` block of the Anthropic Terraform provider's `anthropic_telemetry_destination` resource, always change together. They record the message and the time of the most recent failed delivery of spans. A later successful delivery doesn't clear them. If `last_success_at`, the time of the most recent successful delivery, is later than `last_error_at`, a delivery has succeeded since that failure.